Qonto is a plugin listed in the Claude marketplace at claude.com/marketplace/plugins/qonto. Its listing sums up its purpose in one line: "Manage your Qonto business finances from Claude." The connection itself is called Qonto MCP, and it brings the user's Qonto business account into Claude so that Claude can work with that account once the plugin is connected.